**Copying emails into a chat window every morning**

Marisol runs a small event-planning business. She pastes Outlook messages and passages from OneDrive documents into Claude by hand to prepare client summaries. She assumes anything more direct needs an enterprise contract.

Claude's Microsoft 365 connector fits her case, and it is available on all Claude plans: Free, Pro, Max, Ultra, Team and Enterprise. It is an integration hosted by Anthropic that lets Claude access Outlook, SharePoint, OneDrive and Teams through user-delegated permissions, meaning Claude acts with the signed-in user's own access. Anthropic has completed Microsoft's publisher verification process, which associates its verified Microsoft Partner Network account with the connector's applications to confirm its organizational identity. Since Marisol uses a work account, a Microsoft Entra Global Administrator must complete a one-time consent for her tenant before she can connect.